# Decision guide: terminal, Claude Desktop, Remote Control or VS Code

Claude Code 2.1.347 (December 14, 2026) changed what is available in several of the places where you can work with a session. Match your need to an entry.

**You want Claude Desktop, and you sign in with an API key or a Console account.** The release added `/desktop` and `claude --desktop` for those sign-ins. `/desktop` asks for confirmation before it copies your session to Claude Desktop.

**You want Remote Control on and have an instruction ready.** Text after the command became a message for Claude:

```
/remote-control run the tests
```

This turns Remote Control on and sends the message. Use `/rename` to name the session, and `/remote-control off` to turn Remote Control off.

**You work in VS Code with long sessions.** A "Show older messages" button was added, and it brings back earlier messages in reopened compacted sessions and in very long ones. For the extension's new look, the `claudeCode.transcriptWidth` setting takes narrow, medium or wide.

**You use MCP tools that run for a long time.** MCP tasks are long-running tool calls. The release extended them to forks, to subagents in VS Code and Claude Desktop, and to both of those apps on Bedrock, Vertex and Foundry. If you don't want them, turn them off with an environment variable:

```bash
export CLAUDE_CODE_DISABLE_MCP_TASKS=1
```